**`MyDelegate` in the Zoom plugin's Windows cloud recording example**

`MyDelegate` is the delegate class in the Windows Video SDK cloud recording example of the partner-built Zoom plugin (GitHub repository anthropics/knowledge-work-plugins). It derives publicly from `IZoomVideoSDKDelegate`, the interface whose callbacks it overrides. Its constructor receives an `IZoomVideoSDK*` and uses that pointer to create a `RecordingManager`, the example's own wrapper around the recording calls. The new object is kept in the private member `m_recordingManager`.

```cpp
class MyDelegate : public IZoomVideoSDKDelegate {
private:
    RecordingManager* m_recordingManager;
    
public:
    MyDelegate(IZoomVideoSDK* sdk) {
        m_recordingManager = new RecordingManager(sdk);
    }
    
    // ... other callbacks
};
```